`id: ""` under the `tunnel` key of `values.yaml` asks Anthropic's MCP tunnel Helm chart (Claude Platform research preview, programmatic access) to create a tunnel during install. The setup component places it in the workspace that the Workload Identity Federation rule targets: the organization's default workspace, unless `api.wif.workspaceId` is set. It then records the new tunnel's ID and domain in the `mcp-tunnel` Secret.

```yaml
tunnel:
  id: ""
```